**All model traffic at my company goes through an internal gateway. Does any version of Claude Managed Agents let agents use it?**

Self-hosted Claude Managed Agents does. Choice of inference provider is an optional feature that only the self-hosted server has. It can send model calls to the Claude API, to a cloud provider, or to your own model gateway.

The choice affects other features, so weigh it early. Web tools and fast mode depend on the inference provider. With a model gateway, images and documents sent with a `url` source in a user message don't load, and the model gets only the URL. Sessions should also be created without async tools. To request access to the self-hosted product, contact your Anthropic account team.